**Q: Vacation requests in Remote from Claude Code: possible?**

Yes, through the remote-time-off-workflow skill in the Remote.com plugin. Four actions on time-off requests are covered: submitting, approving, declining and cancelling. Beyond requests, the skill checks leave balances and manages public holidays in Remote. It is meant to be used when a user mentions PTO, vacation, sick days, leave or days off, so asking Claude Code about your vacation is the kind of request it was written for. The plugin reaches Remote's time-off tools from Claude Code via the Remote MCP server.